**Checking how much Claude usage has been consumed**

To find out how close they are to a limit, a Claude user on Pro, Max, Ultra, Team or a seat-based Enterprise plan can look at progress bars covering two periods: the five-hour session and the week. A verified account on the Ultra plan will find no five-hour session limit displayed. The page with these bars is reached by navigating to Settings > Usage, or directly at claude.ai/settings/usage.